An engineer at a game studio downgrades the server that hosts its player-support agents. The newer version had been fetching an access token per agent for the ticketing tool. With the older version installed and the configuration unchanged, the server will not come up.

The older version here is release 0.17 of self-hosted Claude Managed Agents. Per-agent tokens come from workload authorization grants (WAG), a beta feature in which the server signs a short-lived JWT for an agent and exchanges it for an OAuth access token. Releases 0.17 and earlier don't have grants, and they can't start if `agent_identity.wag` is set.

To run such a release, the engineer leaves `agent_identity.wag` unset in the configuration that it uses. Removing the setting clears that startup blocker, but the release still cannot get tokens through grants for the studio's agents.